**Events limited to shell, HTTP and MCP tool handlers**

A shell command, an HTTP endpoint or an MCP tool call (`command`, `http`, `mcp_tool`) is the only kind of handler available on twenty Claude Code hook events, with LLM-based `prompt` and `agent` hooks ruled out. The paired events are `PreCompact` and `PostCompact`, `PreModelSwitch` and `PostModelSwitch`, `WorktreeCreate` and `WorktreeRemove`, and `Elicitation` and `ElicitationResult`. Changes are covered by `ConfigChange`, `CwdChanged`, `FileChanged` and `DirectoryAdded`. The rest are `InstructionsLoaded`, `Interrupt`, `MessageDisplay`, `Notification`, `PreSkillShellCommand`, `SessionEnd`, `StopFailure` and `SubagentStart`.